Every pause in a bakery supplier's delivery-route planner ends with the reply "ok", whether a route is ready, still computing, or was never started. Claude gets no information from that word.

Under async tools on the Messages API, the application answers Claude's `wait` call, the tool Claude uses to pause for results. Anthropic's Python loop replies with a `tool_result` that has no `status`, and its text reflects the state. `late_results` are the final results collected during the hold, `running` holds open calls, and `held_seconds` is measured with `time.monotonic()`:

```python
if late_results:
    wait_answer = "A result arrived."
elif running:
    wait_answer = f"No news. The wait ended after {held_seconds} seconds."
else:
    wait_answer = "No call is running."
result = {"type": "tool_result", "tool_use_id": call.id, "content": wait_answer}
```

The finished route is not placed inside that answer. It is a separate final `tool_result` for the original call, and late results follow the response's own results in the same `user` message.